**The MCP Server Dev Plugin**

MCP Server Dev, identified as `mcp-server-dev`, is a plugin listed in the Claude plugin marketplace. It supplies skills for designing and building servers that use MCP, the Model Context Protocol, and that work with Claude. Its listing names four areas of guidance: deployment models (remote HTTP, MCPB and local), tool design patterns, auth, and interactive MCP apps.

The plugin is made of three composable skills: `build-mcp-server`, `build-mcp-app` and `build-mcpb`. Taken together they follow a server from its first design questions to its release. The process begins with choosing a deployment model and a tool design pattern, continues through scaffolding code and adding authentication, and ends with packaging the result for distribution.

Three kinds of MCP server fall within the plugin's scope:

1. Remote streamable-HTTP servers.
2. Interactive MCP apps, which carry embedded UI widgets.
3. MCPB bundles, the installable package format that the plugin uses for local machine access.

Reference files accompany the skills. According to the marketplace listing, these files cover auth flows, widget templates, iframe sandbox constraints, manifest schemas and security hardening guidelines. A developer working through the plugin therefore has material on authentication, interface widgets and hardening alongside the guided steps themselves.